# Briefing: what moves and what stays when Chat and Cowork are unified

This briefing is for Claude Enterprise admins adopting the unified Claude experience, enabled by the setting Chat and Cowork unified.

**Tasks move between devices.** A member who begins something in the desktop app can resume it from a browser or the mobile app.

**Local access stays optional.** Nobody has to connect a computer. Members who choose to can link one through the desktop app, which lets Claude work with local folders, local MCP servers, and applications. Your device policies govern this, and so does the Computer access setting for web, mobile, and scheduled tasks.

**Usage moves to a new line.** Reports list it as Chat and Cowork unified. Counting and billing stay the same; only the filing differs. Any total of Chat and Cowork spend, tokens, or messages should include the unified line, while headcount should come from the overall active users count.

**The record stays with the conversation.** History, sharing, export, the Compliance API, and your data retention setting all work from it.

| Data | Covered by custom retention (30-day minimum)? |
|---|---|
| Conversations | Yes |
| Cloud sessions started in conversations | Yes |
| Standalone Cowork cloud sessions | No |
| Scheduled task runs | No |
| Cowork history stored on a member's computer | No |
| Memory of members who have left | No |

Conversations and the cloud sessions started in them follow either member deletion or that custom setting.